**Limits on memory store `metadata`**

The `metadata` map of a Claude API memory store has three size limits. A store carries at most 16 key-value pairs. Each key is 1 to 64 characters long. Each value is at most 512 characters. A memory store is a workspace-scoped container for agent memories, created with the beta endpoint `POST /v1/memory_stores`, and `metadata` is where developers keep pairs for their own use.